**If I hand the Ruby client a credential, can the environment still take over as a backup?**

No. With the Anthropic Ruby SDK release for Claude API version `2026-10-21`, `Anthropic::Client.new` uses the one credential you pass and does not fall back to the environment or to a profile on disk. The search happens only when no credential argument is given, and the first match wins:

1. `ANTHROPIC_API_KEY`
2. `ANTHROPIC_AUTH_TOKEN`
3. `ANTHROPIC_PROFILE`
4. The workload identity federation variables
5. The active profile on disk

The order matches earlier versions. What changed is blanks: an empty `ANTHROPIC_API_KEY` or `ANTHROPIC_AUTH_TOKEN` counts as unset, so an empty key no longer hides the token and the sources after it. The platform clients keep their own rules.